**Single request vs. workflow vs. agent: the actual difference?**

*Terms get used loosely. What separates them when building on Claude?*

Ask who decides what happens once Claude has answered.

- **Single request:** nobody decides, because nothing follows. The answer Claude returns is the finished result.
- **Workflow:** your code decides. It sends the following request according to a sequence you wrote beforehand.
- **Agent:** Claude decides. It picks every next step and chooses which tools to use.

You can use the same question to classify a feature you're planning on Claude Platform. If your program always sorts a support ticket and then asks for a reply, that is a workflow. If Claude looks up an order and chooses its next lookup from what it found, that is an agent.